**Suggesting argument values to users of an MCP server**

A user who is filling in the arguments of a prompt or a resource template can be helped with suggested values instead of typing everything out. An MCP (Model Context Protocol) server provides these contextual suggestions in a standard form. It knows which prompt is meant from the prompt's name, and which resource template is meant from its URI. The feature that covers this in the 2026-07-28 MCP specification is called completion.